**Q: Using the share listener from the Zoom plugin's Windows capture example, I paused and resumed a share, then shared my own screen, and my callbacks never ran. Which statuses trigger them?**

Only two do. In this Zoom Meeting SDK example, from the partner-built Zoom plugin in Anthropic's knowledge-work-plugins repository, `onSharingStatus` calls the started callback with the user ID on `Sharing_Other_Share_Begin` and the stopped callback on `Sharing_Other_Share_End`. Both concern someone else's share. `Sharing_Self_Send_Begin`, `Sharing_Self_Send_End`, `Sharing_View_Other_Sharing`, `Sharing_Pause` and `Sharing_Resume` are only logged. Below, `m_onStarted` and `m_onStopped` are the callbacks passed to the constructor of `MeetingShareCtrlEventListener`:

```cpp
case Sharing_Other_Share_Begin:
    std::cout << "User " << userId << " started sharing" << std::endl;
    if (m_onStarted) m_onStarted(userId);
    break;
case Sharing_Other_Share_End:
    std::cout << "User " << userId << " stopped sharing" << std::endl;
    if (m_onStopped) m_onStopped();
    break;
```